Which option fits a quiet agent depends on what the harness and platform can do. If the platform supports mid-conversation system messages, the harness can append a turn-scoped reminder (beta) once Claude Fable 5.2 has gone several tool calls without readable output. If it can't, a single system prompt sentence asking for periodic one-line updates takes the reminder's place. Separately, system prompt text can request a line of intent before work starts and a recap at the end. These make up the three documented ways to keep users informed during long Claude Fable 5.2 turns.